**Signing in with existing corporate credentials**

Employees can use the work logins they already have when Claude Desktop on 3P authenticates to Amazon Bedrock through IAM Identity Center, and the per-device steps do not change. This is possible where the organization runs a SAML identity provider such as Okta or Microsoft Entra ID. The administrator makes that provider the identity source for IAM Identity Center, an optional step known as federating Identity Center to the IdP.